**Which Compliance API calls return MIP labels?**

*Short version please: where do Purview sensitivity labels show up in Claude's Compliance API?*

There are three places that can carry the Microsoft Purview sensitivity labels (MIP labels, classifications such as Confidential) that a file had at upload:

1. The Get file metadata response, for files in chats.
2. The entries of the `files` array that Get chat messages returns on messages.
3. Three activity types in the Activity Feed: `claude_file_uploaded`, `claude_project_file_uploaded`, and `claude_project_document_uploaded`.

In each one, look for the `purview_sensitivity_labels` field. It isn't guaranteed to be there, so handle an absent or `null` value. Label reporting is a beta feature for Claude Enterprise organizations.